Content ideas on Pressmaster are meant to follow the direction a particular user would naturally take a conversation. To find them, each user interaction with the platform triggers an agent that reasons across three kinds of signal: audience intelligence, real-time trends and the knowledge the user has accumulated there. According to Anthropic's case study, this Claude-driven background layer is what Pressmaster's CEO, Raoul Plickat, calls the ideation ecosystem.